**I'm designing a table for Safety Cases. Which columns will I need, and how do I refresh a single row?**

Each object from Claude Platform's Safety Cases API (beta, part of the Compliance API) carries `type`, `id`, `organization_id`, `status`, `created_at`, `updated_at`, `workspace_id`, `policy_categories`, `enforcement_action`, and `transcripts`. The `type` is `compliance_review_case`, and an `id` looks like `rvc_01Hq3Zt8KpWv5NcR2yLbXs7D`.

Several of these aren't flat strings. `status` is an object such as `{"type": "open"}`, `policy_categories` is a list such as `["cyber"]`, and `enforcement_action` can be `null`. `transcripts` lists the flagged messages, each entry holding an `item_id` and a `user_profile_id`.

To refresh one row, send `GET /v1/compliance/review/cases/{case_id}` with that Safety Case's `id`.